Before a release, a QA tester opens the browser console during a video call and finds red cross-origin errors pointing at a Zoom address. Calls connect and media flows, but she wants to know whether to file a blocking bug.

The Zoom plugin's troubleshooting guide for the Zoom Video SDK on the web addresses exactly these CORS errors to `log-external-gateway.zoom.us`. It attributes them to the COOP/COEP headers (`Cross-Origin-Opener-Policy` and `Cross-Origin-Embedder-Policy`) blocking Zoom telemetry. The guide rates the impact as none: the errors are harmless and the SDK works fine. Its advice is to ignore them, since they concern telemetry and do not affect functionality. The same guide adds that such errors deserve attention only when real join or media API failures accompany them.